**Is there a toggle somewhere in Claude Code to stop Claude from rerunning failed commands outside the sandbox?**

There is. Run `/sandbox`, open the **Overrides** tab, and choose the **Strict sandbox mode** option. By default, Claude can ask to retry a command outside the Bash sandbox, and an allow rule, auto mode's classifier, or `bypassPermissions` mode can approve that with no prompt. Strict sandbox mode keeps those retries inside the sandbox. Two kinds of commands can still run outside it: those you listed in `sandbox.excludedCommands` and those you type yourself after `!`. If you prefer a settings file to the menu, set `sandbox.allowUnsandboxedCommands` to `false` in `~/.claude/settings.json`.